# Review checklist for Zoom Windows Meeting SDK authentication code

Use this list to compare a C++ app with the authentication example in the Zoom plugin for Claude, which lives in Anthropic's knowledge-work-plugins repository.

**File setup**
- The headers `windows.h`, `zoom_sdk.h` and `auth_service_interface.h` are included.
- SDK names come from the `ZOOM_SDK_NAMESPACE` namespace.

**Listener**
- The class that receives authentication events derives from `IAuthServiceEvent`.
- It overrides `onAuthenticationReturn(AuthResult ret)`, where the result arrives.
- Like the example, it also overrides `onLogout`, `onZoomIdentityExpired`, `onZoomAuthIdentityExpired` and `onLoginReturnWithReason`, the last of which JWT (JSON Web Token) authentication does not use.
- `onNotificationServiceStatus` sits inside `#if defined(WIN32)`.

**Waiting loop**
- Windows messages are processed during the wait. The plugin's guide labels this critical for SDK callbacks such as `onAuthenticationReturn`.
- The loop ends when the authenticated flag is set or a timeout passes. The example's `WaitForAuthentication(int timeoutSeconds = 30)` defaults to 30 seconds.
- Each iteration sleeps 100 milliseconds so that the CPU does not spin.

The example's loop has this shape, with the timeout check left out. `g_authenticated` and `g_exit` are global flags.

```cpp
while (!g_authenticated && !g_exit) {
    MSG msg;
    while (PeekMessage(&msg, NULL, 0, 0, PM_REMOVE)) {
        TranslateMessage(&msg);
        DispatchMessage(&msg);
    }
    std::this_thread::sleep_for(std::chrono::milliseconds(100));
}
```

**Shutdown**
- `DestroyAuthService` is called on the auth service, and `CleanUPSDK()` follows it.